To keep an agent's non-administrator creator from undoing a pause on a self-hosted Claude Managed Agents server, have an administrator set it. Under the built-in roles, a pause set by an administrator can be lifted by administrators alone. This works even if the creator paused the agent first, because a second pause by an administrator takes it over. Requests sent with the server API key have administrator standing for these rules.